**Q: New here. Does the Claude Platform have somewhere to upload a file and then just point to it from a request?**

Yes, that is the job of the Files API. Anthropic launched it in beta on May 22, 2025. It let developers upload files and then reference them in two places: the Messages API, and the code execution tool.

The second place matters if you want Claude to work on a file with code. The code execution tool launched in beta on the same day, as a tool that let Claude run Python code in a secure, sandboxed environment. A file uploaded through the Files API could be referenced there as well as in an ordinary Messages API request.